Priya owns an organization in Claude for Government and wants her data engineering team, and nobody else, to try Code in Claude Desktop. Her first idea was to ask the other staff not to touch it.

Group-specific settings on the Config page handle this. A directory group is a group that the identity provider has pushed to Claude for Government over SCIM. Code in Claude Desktop is a simple value, meaning the most specific level that sets it wins, and organization group settings sit below the organization.

Priya opens **Settings > Config** in the admin portal and turns the feature off for the organization. On that same page she chooses the data engineering group in the scope bar and turns the feature on. An engineer who also belongs to a higher-priority group that has configuration gets that group's settings instead.